**Beta labels across Claude Managed Agents on the Anthropic managed offering**

Claude Managed Agents can be used through Claude Models on Google Cloud (Anthropic managed), which is the Claude API run by Anthropic and reached from a Google Cloud project. Sessions are included. Every other Managed Agents feature listed for the offering is marked beta. Among those beta features are agent configurations, async tools, event deltas, GitHub access, outcomes, permission policies, session budgets and vaults.